**Claude Agent SDK Quickstart**

The Quickstart for the Claude Agent SDK, part of the Claude Code docs, takes a developer from nothing to a first working agent. It covers installing the SDK, setting an API key, and building an agent that finds and fixes bugs in existing code. An agent, in this sense, is an application that completes a task by planning its own steps and calling tools that read files, run commands, or edit code. The Agent SDK itself is a library, programmable in Python and TypeScript, that provides the tools, agent loop, and context management behind Claude Code.